Payer, provider, pharma and general engineering work in healthcare can all be covered by installing one plugin rather than several. That plugin carries skills for each of those areas and arrives with hosted MCP servers already connected. According to its README, a skill is loaded only when relevant, which keeps the bundle cheap. The plugin is Claude for Healthcare, and it lives on GitHub in the anthropics/healthcare repository.